A shared result occurs in a measured latency search when a single configuration (model, effort and thinking setting) is both the fastest eligible one at no more than today's cost per task and the fastest eligible one overall. For a Claude API workload whose cost limit is no higher than today's cost, this is always the outcome, and the report says so plainly. Every result is listed with its tied set, the configurations tied with it. Where the user gave a latency target, the report also states whether each result meets it.